**The cost of retaining recent turns after a summary**

Thinking blocks in recent turns were produced against the full earlier history. Once a client swaps that history for a summary, the Claude API's preserved-thinking check, active on models like Claude Mythos 5.1 and Claude Sonnet 5.5, no longer finds the conversation those blocks recorded. A product that wants the recent turns verbatim keeps their text and tool calls and removes two block types, `thinking` and `redacted_thinking`. Under a rolling keep-last-N design, each client-side compaction repeats this strip and gives up that reasoning again.